The reasoning block is closed before the answer block opens in an example `claude-opus-5-6` stream from the Claude Messages API that uses adaptive thinking with a summarized display. After `message_start`, index 0 begins as a `thinking` block, receives a `thinking_delta` and then a `signature_delta`, and ends with `content_block_stop`. Index 1 then begins as a `text` block, receives a `text_delta`, and gets its own `content_block_stop`. The turn's outcome, `stop_reason` `end_turn`, comes next in `message_delta`, and the final event is `message_stop`.